# How to build a `file_upload` input in the beta Messages API

The `file_upload` tool belongs to the browser toolset of the Claude platform's beta Messages API. Its input type, `BetaBrowserFileUploadInput`, sets the value of a file-input element to one or more files. A valid input comes together in four steps.

**1. Get a reference to the element.** The target has to be an element reference, of type `BetaBrowserRefTarget`. Such a reference is a string like "ref_7" that an earlier `read_page` or `find` result returned.

**2. Check that the reference is still good.** References are scoped to the tab that produced them. Navigation or a major re-render makes them stale.

**3. Name the files.** At least one of `paths` or `document_ids` is required. Put file paths on the browser executor's filesystem in `paths`. Put references to files the harness has staged in `document_ids`, which exists for deployments where the browser executor cannot read the caller's filesystem. Each field is an optional array of strings with a minimum of 1 item.

**4. Pick the tab if needed.** The `tab_id` field is optional, and leaving it out means the action goes to the active tab.

The finished input below uses a placeholder for the path:

```json
{
  "target": { "type": "ref", "ref": "ref_7" },
  "paths": ["<path on the browser executor's filesystem>"]
}
```

Config overrides for this tool are held in a separate object, `BetaBrowserFileUploadConfig`. Other browser tools have equivalents: `BetaBrowserDoubleClickConfig` for `double_click` and `BetaBrowserCloseTabConfig` for `close_tab`.